The Morningstar Credit Analytics connector for Claude includes three loan tools and two newsflash tools. The loan tools are `LoanSearch`, `LoanDetails` and `LoanModeUi`. The newsflash tools are `get_newsflash_for_loan` and `newsflash_search`. On the connector's Claude marketplace page, the loan tools follow the deal tools, and the two newsflash tools come right after them.